**Retrieve a Message Batch with curl**

The Retrieve a Message Batch endpoint of the Claude API can be called from a shell with curl. In the command below, the variable `MESSAGE_BATCH_ID` holds the ID of the batch, the `anthropic-version` header is set to `2026-10-21`, and the API key in `ANTHROPIC_API_KEY` is sent as a Bearer token in the `Authorization` header.

```bash
curl https://api.anthropic.com/v1/messages/batches/$MESSAGE_BATCH_ID \
    -H 'anthropic-version: 2026-10-21' \
    -H "Authorization: Bearer $ANTHROPIC_API_KEY"
```